**Automatic mode detection (Claude Code Action)**

Automatic mode detection is how Claude Code Action, the GitHub action in anthropics/claude-code-action, picks its execution mode. It reads the workflow context and chooses between two modes: Interactive Mode, also called tag mode, and Automation Mode, also called agent mode. Because the action makes this choice itself, no manual mode configuration is needed. The feature is described in `docs/experimental.md`, which cautions that experimental features are unstable, unsupported for production use, and subject to change or removal at any time.